One set of guardrails, one place to govern every AI call and one library of what has been built: these are the features of a single platform underlying every product, the alternative to teams setting up separate AI tools. That design was settled early at Alter Domus, the private markets fund administrator whose AI platform is built on Claude. Anthropic's case study attributes the decision to the technology organization under Chief Technology Officer Demetry Zilberg.